Being valid under the standard is not the only test for a schema that shapes Claude's JSON response. The Claude API places limitations on JSON Schema and also sets complexity limits, and a developer bringing an existing schema should check it against both. Subject to those two conditions, standard JSON Schema works with structured outputs, the feature that makes Claude's responses follow a schema so that code can parse them.